The Dreams feature of Claude Managed Agents runs as a job with two inputs and one output. The inputs are a memory store and transcripts of past sessions. The output is a new memory store in which the content has been reorganized. A memory store is a collection of text documents that an agent reads and writes so that information persists from one session to another.